What keeps a student motivated through difficulties, where support is needed most, which parts of learning are hardest, and which way of learning works best (visual, verbal, hands-on and so on) are four questions asked before a student engages with AI. The AI Fluency for Students course on Claude Academy groups them in its self-reflection exercise under the name learning style and challenges.